What has to be done before the first session in Claude Managed Agents can run? A saved configuration must be in place for the session to point at, because sessions refer to it by ID. That configuration survives between runs, carries versions, and is made a single time no matter how many sessions later use it. A support application that opens a thousand sessions can pass the same ID a thousand times. This prerequisite is the agent object, served at `/v1/agents`, and with no agent there is no session.